**The partial Token value on an MCP tunnel's page**

The **Token** value shown for a connect token on an MCP tunnel's page is partial, and it is how an Owner recognizes the old token after a replacement in Claude Enterprise. The page opens from **Organization settings > Tunnels** in claude.ai. Having matched the partial value, the Owner (or Primary Owner) opens that token's three-dot menu and selects **Revoke**. This should wait until no install of the tunnel stack uses the token, since installs disconnect when their token is revoked.